**Does `tuf refresh failed` mean I have to change firewall rules, or is there a way around that? Context: verifying an MCP tunnel release for Claude Enterprise.**

You have two options, and only one of them touches your network rules. Either allow the connection to `tuf-repo-cdn.sigstore.dev` from the machine where cosign runs, or run the same verification from another machine. If a firewall change would take days to approve, the second option avoids the wait.

Skipping the check isn't a third option. As long as cosign verification of the MCP tunnel chart or image fails, leave it uninstalled and don't run it. Should the retry produce an error other than `tuf refresh failed` or `no signatures found`, contact your Anthropic account team.